A Model Context Protocol (MCP) proposal that succeeds passes through four statuses in order, starting at `Draft`, moving to `In-Review`, then `Accepted`, and ending at `Final`. An SEP can also end in one of the additional terminal states, which are `Rejected`, `Withdrawn`, `Superseded` and `Dormant`. This set of statuses makes up the review flow of SEP-1850, "PR-Based SEP Workflow", which the MCP project accepted on 2025-11-28.